**Q: I heard Claude's voice mode got a big update in the summer of 2026. What actually changed?**

Anthropic announced the update on July 23, 2026, as a beta, and it brought three changes. The first concerns models: voice mode began running on Claude Opus and Claude Sonnet as well as Claude Haiku. The second is tool access, since voice mode gained the ability to reach the tools a user has connected to Claude, Gmail and Slack among them. The third is language coverage, which grew to many more languages, such as French, Hindi and Japanese. How much of this you get depends on your plan. The Free plan includes Claude Haiku and one connected tool, while Opus, Sonnet and all of your connected tools come with paid plans.